`stop_reason: "refusal"` is what a client receives when safety classifiers decline a request to Claude Haiku 5.5. Classifier declines are new compared with Claude Haiku 4.5. Server-side fallback isn't available for Claude Haiku 5.5, so the client has to handle this stop reason in its own code. Developers should also remove any prompt instructions that ask the model to write its reasoning.